**As an admin, what controls do we get over computer use in Claude Team or Enterprise, and who holds them?**

Computer use, the beta feature that lets Claude take screenshots and work in apps members approve, is off by default on these plans. Control belongs to Owners and Primary Owners. They can turn the feature on or off, and they can change the App access lists, which block or allow apps. Anthropic attaches a caveat to the second control in its November 20, 2026 announcement: "The lists have gaps." An Owner configuring App access should therefore not treat the block and allow lists as complete coverage.